A trainer at a design studio writes onboarding handouts and wants one keyboard shortcut to print for everyone. Designers also ask her whether they may show Claude what is on their screen or a file open in another program. The studio uses Claude Desktop on 3P (third-party).

Her questions concern Quick Entry, which administrators manage with three keys in the Capabilities category. `quickEntryDefaultShortcut` is named "Default Quick Entry shortcut" in the app and covers the handout. `quickEntryScreenshotsEnabled` is "Allow screenshots of the screen and other apps", and `quickEntryFileSharingEnabled` is "Allow sharing files open in other apps". The studio's administrator can set these in an MDM profile or the local configuration file, or return them from a bootstrap server, unless a key is labeled otherwise. All three also work with Admin Console deployments.